The `k12-lesson-plan-creation` skill limits standard lookup in the Learning Commons Knowledge Graph to 3 calls to `find_standard_statement`. Results from the wrong grade band or course count as a miss. After a miss, Claude is told to spend the remaining attempts on different keywords, such as the course name, the era or the standard family, rather than falling back early. If 3 calls produce no usable standard, searching stops: Claude proceeds with the best-matching standard from training knowledge for the grade and topic and adds the partial-coverage footer to the lesson plan.